The `omitzero` tag appears on several kinds of request field in the Anthropic Go SDK: maps, slices, string enums such as `Model`, and every struct other than `time.Time`. For these, the zero value is left out of the request body or query sent to the Claude API. Being required does not change this, so a required slice or enum that was never set is simply absent. An empty struct literal counts as omitted too, as with the illustrative `Origin` type:

```go
Origin: anthropic.Origin{}, // the zero value of [Origin] is considered omitted
```